**Q: We run the Claude apps gateway with Amazon Bedrock behind it. Can I make one of our Bedrock guardrails apply to everything developers send, without touching each laptop?**

Yes, you configure it on the gateway. In `gateway.yaml`, add a `guardrail` block to the `provider: bedrock` upstream (an upstream is a destination the gateway sends inference to). The gateway then applies that guardrail to every inference request it sends through that upstream. The gateway server needs Claude Code v2.1.281 or later.

```yaml
upstreams:
  - provider: bedrock
    region: us-east-1
    auth: {}
    guardrail:
      id: gr-abc123
      version: "1"
```

The principal that signs the upstream's requests also needs `bedrock:ApplyGuardrail` on the guardrail. If you list several `bedrock` upstreams, set the block on all of them or on none. Filters that Bedrock runs only on tagged input also need the `input_tagging` key.